No S3 bucket has to be provided for a Managed Agents memory store on Amazon Bedrock, and no mount appears in the sandbox, when the service takes care of the memories. In the Claude API beta, that arrangement is the managed backend, written `{"type": "managed"}` in the store's `backend` field. The endpoint `POST /anthropic/v1/memory_stores` offers no other backend type.